`ant auth login` has a second job besides the first sign-in: it is the recovery step when token renewal fails. For an application built on the Anthropic Ruby SDK, the usual renewal is this command:

```bash
ant auth print-credentials --access-token > /dev/null
```

Should it warn that it couldn't renew the access token, sign in again:

```bash
ant auth login
```

When the renewal command succeeds, leave the Ruby application running. The SDK reads the new token the next time it sends a Claude API request, so restarting the process is unnecessary.